**Copying a Claude Code session to Claude Desktop**

Someone signed in to Claude Code with a Console account or an API key can copy a session over to Claude Desktop, and is asked before the session is copied. The command that does this is `/desktop`. Version 2.1.347 added it for these two kinds of sign-in, together with a command-line form:

```
claude --desktop
```